**Q: Most vendor credentials I hold lapse after a while. How long is a Claude Academy completion badge good for, and do I have to requalify each time a new Claude version is released?**

It has no expiry date. A Claude Academy completion badge is a record that you completed the course in the form it had when you took it, and the badge's verification page displays the issue date, so anyone checking can see when that was.

New Claude versions don't create any re-certification requirement. If a course gets a substantial update, you're welcome to take it again, but that is your choice rather than an obligation.